**I always thought only coding agents could get near-total cache reads. Mine does research. Is its ceiling much lower?**

Barely. In aggregated first-party Claude API usage for the 14 days ending August 23, 2026, the top decile of agent-loop organization-days (one organization's traffic on one day) read 95.9% or more of input tokens from the prompt cache for coding. For support, research, data and other agents, that mark was 94.2% to 94.8%, under two points behind.

A separate request-level view, drawn from a six-hour sample, covers coding requests with 25 or more prior tool calls: 92% of input was read from the cache, 7% was written to it, and under 1% was uncached. That split is for coding only and rests on the short sample.